**Where MCP icons can be attached**

The `icons` property of the Model Context Protocol (MCP), as defined in revision 2026-07-28, can be attached to four kinds of objects. On an `Implementation`, an icon is the visual identifier of the MCP server or client. A `Tool` icon represents the tool's functionality, a `Prompt` icon is displayed alongside prompt templates, and a `Resource` icon indicates the type of resource.